The Claude API, Claude Models on Google Cloud (Anthropic managed), Claude Models on Google Cloud (Google managed) and Microsoft Foundry (hosted on Anthropic) have the broadest model list for the computer use tool, which lets Claude operate a desktop. On these four platforms, the tool is available through the Messages API, not in beta, for these models:

- Claude Fable 5.2, 5.1 and 5
- Claude Mythos 5.2, 5.1 and 5
- Claude Opus 5.6, 5.5, 5 and 4.8
- Claude Sonnet 5.6, 5.5 and 5
- Claude Haiku 5.5